A dashboard that shows a list of models and the details of a chosen one on Claude Models on Google Cloud (Anthropic managed) does not need the user or admin role. The predefined IAM role `roles/claude.viewer` is sufficient, and `roles/claude.user` and `roles/claude.admin` work too. Fetching the list with `GET /v1/models` relies on `models.list`, and fetching one model with `GET /v1/models/{model_id}` relies on `models.get`.